# `web_fetch` and `web_search` compared: how data can leave

Both built-in web tools in Claude Managed Agents (beta) send something outward, and each needs a different permission policy, the per-tool setting that allows, holds or evaluates a call.

| | `web_fetch` | `web_search` |
| --- | --- | --- |
| What goes out | The URL, which can carry data to the site it points to | The query text |
| What `allowed_domains` limits | The sites the agent can fetch | The sites that results come from, not the query's contents |
| Recommended policy | `auto` | `always_ask` if the agent handles data you would not want in a query, otherwise `always_allow` |

`web_fetch` has one more safeguard: it opens only URLs that already appeared in the session from an accepted source. An address found solely in Claude's own output, in `bash` or other sandbox tool output, in an MCP tool result, in an attached file, in the system prompt or in the agent's configuration is refused. Listing a host in `allowed_domains` does not make it a seen URL either. To supply a missing address, put it in a user message.

Matching is looser than it may look, because `example.com/docs` can count without `https://`. A link shown as words, like "Contact support", cannot always be opened.

The safeguard makes it harder for injected text to assemble a URL that holds private data, yet addresses still arrive through end-user text, search results, fetched pages and custom tool results. For that reason `allowed_domains` stays necessary. That list also has no effect on `bash`, so restrict the environment's network separately. Developers coming from the Messages API will find a similar URL rule there, with a different set of accepted sources.